The demand-letters README of the litigation-legal plugin, in Anthropic's claude-for-legal repository, sets a rule for corrections and versions: "Never overwrite a sent draft." If a letter has been sent and then needs revision, a supplemental demand being its example, the revision is started as a new file, `draft-v2.docx`. The README's reason is that the history of versions is itself a useful record.